**Q: I'd like to test turning off Anthropic Human Review in a Claude Platform workspace and flip it back afterward. Any lasting effects?**

One effect is permanent: Access Transparency turns on for that workspace, and it can't be turned off once it's on. Access Transparency records Anthropic personnel access to the data that it covers.

On Claude Platform and on Claude Models on Google Cloud (Anthropic managed), it is enabled one workspace at a time, and any of three actions triggers it: turning on Enterprise Frontier Safeguards (EFS, in beta), attaching a customer-managed key, or turning off Anthropic Human Review for that workspace. If your company offers EFS to its customers, different Access Transparency rules apply, but only in the organization that carries the customers' traffic.